**Q: I run a small shop and someone mentioned that Claude has a cash flow tool. What do I actually get out of it?**

That is the cash-flow-snapshot skill, part of Anthropic's Small Business plugin in the anthropics/knowledge-work-plugins GitHub repository. It produces a 30/60/90-day cash flow forecast. The forecast carries percentage-variance confidence bands, meaning a low and a high figure around the expected one, and named risk flags that call out specific risks. You receive two outputs: a concise chat summary and a downloadable XLSX workbook, which is made with the xlsx skill. Anthropic notes that the plugin does not provide financial, tax, legal or HR advice, so review the results yourself and with a qualified professional where appropriate.